**Q: New to Managed Agents here. When I list a session's events I get everything mixed together. Can I ask for only the tool calls?**

Use the `types[]` query parameter on the Claude API's beta List Events endpoint for Managed Agents sessions. It takes an array of event types, and the values are the same strings that appear in the `type` field of the returned events, such as `user.message` or `agent.tool_use`:

```
GET /v1/sessions/{session_id}/events?types[]=agent.tool_use
```

Because the strings match, you can look at the `type` of an event you've already received and use that value as the filter. You're seeing everything now because `types[]` is optional, and omitting it returns all event types.